grow-pipeline, a skill in Anthropic's Small Business plugin, does not send outreach without an explicit yes from the owner for that specific batch. The approval request has to state four things: how many messages, to whom, on what schedule, and from which account. Consent is also limited within a sequence. Approving message one does not approve the follow-ups, which are either confirmed separately or left as drafts.